Rosa owns a family restaurant and is nervous about letting an AI near her supplier bills and staff wages. Her fear is finding out in the morning that money left the account overnight.

The README for Anthropic's Small Business plugin for Claude describes "approval gates everywhere," meaning points where work stops until the owner agrees. Every skill pauses before taking action. Nothing is sent, posted, paid or written to the user's systems without an explicit yes. For bills, coding them and paying them are two separate approvals, so Rosa agreeing to the first does not release a payment. For wages, the README says: "Payroll is staged; you press the button." The final step on payday stays with Rosa.